**What does `speed: "fast"` cost on the newer models? Comparing Opus 5.5, Fable 5.2 and Mythos 5.2 on the Claude API.**

All three support fast mode in Messages API requests. On the Claude API, fast mode for Claude Fable 5.2 costs $16 USD per million input tokens and $80 USD per million output tokens. Claude Opus 5.5 in fast mode costs half that, at $8 and $40.

Claude Mythos 5.2, which is available only to organizations verified through Anthropic's verification programs, matches Fable 5.2's fast mode price on the Claude API: $16 input and $80 output. If you keep `speed: "fast"` when migrating from Opus 5.5, re-baseline your costs against these rates.